`code_execution_network_egress_enabled` and `sso_provisioning_mode` are two rows in the effective organization settings of Anthropic's Compliance API whose values depend on another feature. The egress row is `false` whenever code execution is off. The provisioning row shows a configured SCIM (System for Cross-domain Identity Management) mode only while directory sync is enabled. Both come from `GET /v1/compliance/organizations/{org_uuid}/settings`, which reports enforced state rather than the last-stored configuration.